Before committing his weekends to red-teaming, a graduate student in machine learning wants to know what Anthropic would actually do with the work of outside testers. The stated objectives of Anthropic's Model Safety Bug Bounty Program, which runs on HackerOne, answer his question. There are three. The first is to identify universal jailbreaks in Anthropic's deployed systems with ASL-3 protections, where a universal jailbreak is a technique that reliably elicits policy-violating responses whatever the input prompt. The second is to provide continuous assessment of how effective Anthropic's safeguards are. The third is to test whether Anthropic's monitoring systems can detect vulnerabilities. The Program builds on Anthropic's previous bug bounty initiatives, and its scope is limited to biological jailbreaks of the Constitutional Classifiers system.